**Q: As I understand it, the only way to download part of a GEO study with `sra_geo_fetch.py` is to answer the interactive menu. Is that right?**

A: No, the menu is optional. In the nextflow-development skill of Anthropic's bio-research plugin, the `download` command also accepts the subset directly through `--subset`. Review the sample groups first with the `groups` command, which lists the available group names, and then pass the one you want:

```bash
python scripts/sra_geo_fetch.py groups GSE110004

python scripts/sra_geo_fetch.py download GSE110004 -o ./fastq \
    --subset "RNA-Seq:PAIRED" --parallel 6
```

The second command fetches only the paired-end RNA-Seq data of study GSE110004 into `./fastq` without showing the selection menu. Its `--parallel 6` raises the number of parallel downloads from the default of 4 to 6.